Each evening, a field-inspection app turns a technician's scattered notes into a multi-page site report. Technicians sit in their vans waiting for the last page before they can drive home, and the company would pay more per report to shorten that wait.

Fast mode on Claude Platform makes this trade. With supported Claude models, such as Claude Opus 5.5, it delivers up to 2.5x higher output tokens per second than standard speed, so a long report is written out sooner. The figure is an upper bound, and the speed comes at premium pricing.

Fast mode is opt-in. In the Messages API, a request asks for it by setting `speed: "fast"`. The app can set it on the reports that technicians wait for and omit it on work that nobody is watching. Microsoft Foundry differs: the deployment sets the speed, and `speed` is left out.